**Rules for `export const meta`**

`export const meta` must be the first statement in a saved Claude Code dynamic workflow script, the JavaScript file that orchestrates subagents. It has to be a plain object literal with a `name` and a `description`:

```javascript
export const meta = {
  name: 'audit-routes',
  description: 'Audit every route handler for missing auth checks',
}
```

Only literal values are allowed inside it. A variable, a function call, or a spread causes Claude Code to drop the workflow's `/<name>` command from `/` autocomplete.